Something recorded in the workspace notes won't be read by Claude in a Slack group DM, and nothing from the group DM gets written into those workspace notes. Claude maintains a separate set of notes for the group DM and reads only that set there. This separation is how memory works for Claude Tag in group DMs, and it is one of the differences from a channel.